**Q: Our deploy script might add the same service account to the same workspace twice, possibly with a different role the second time. What happens on the repeat call?**

The role gets overwritten. When a service account is already an explicit member of the workspace, the Claude API's Create Service Account Workspace Member endpoint (`POST /v1/organizations/workspaces/{workspace_id}/service_accounts`) replaces its `workspace_role` with the value supplied in the new request.

Suppose the service account was added earlier as `"workspace_admin"`, and your script then sends this body:

```json
{
  "service_account_id": "svac_01SDCCSbTxrXDpWc1phhtcfK",
  "workspace_role": "workspace_user"
}
```

After the call, the service account holds `workspace_user` in that workspace. Check the role that your script sends, because it determines what the service account can do there. Each call requires an OAuth access token with the `org:admin` scope, not an Admin API key.